**Headers for token counting on Google Cloud (Anthropic managed)**

On Google Cloud (Anthropic managed), a request to the Claude Token Count API, the endpoint that counts input tokens without creating a Message, sends three headers. `Content-Type` declares a JSON body, `anthropic-version` sets the API version to `2026-10-21`, and `Authorization` carries a bearer token printed by a `gcloud` command. As curl options they look like this:

```bash
-H 'Content-Type: application/json' \
-H 'anthropic-version: 2026-10-21' \
-H "Authorization: Bearer $(gcloud auth application-default print-access-token)"
```